Outbound traffic from the Claude Code reference dev container is limited to a set of allowed destinations. This kind of egress restriction narrows what a session can reach, which matters most when Claude Code runs with `--dangerously-skip-permissions`. The file responsible is the script `init-firewall.sh` in `anthropics/claude-code`, and it determines which destinations are permitted. It depends on the `NET_ADMIN` and `NET_RAW` capabilities set in `runArgs`. Teams with other network controls can omit the script and the capabilities, since Claude Code works without them.